Onboarding and migrations is one of the 9 operational domains covered by the structured skills in the CockroachDB plugin for Claude Code. The plugin's listing in the Claude plugin marketplace names three items under this domain: MOLT fetch, replicator and verify. These skills belong to the 22+ that ship with the plugin, which links Claude Code directly to CockroachDB clusters.